One local folder per session keeps the outputs of different Claude Managed Agents runs (beta) apart. In C#, create `session_files/<session ID>`, page through the files scoped to that session, and write every downloadable one into the folder under its file ID. The `Betas` value is required for the `ScopeID` filter, and the bytes reach disk through `ReadAsStream()` and `CopyToAsync`.

```csharp
var outDir = Directory.CreateDirectory(Path.Combine("session_files", session.ID));
var files = await client.Beta.Files.List(new()
{
    ScopeID = session.ID,
    Betas = ["managed-agents-2026-04-01"],
});
await foreach (var file in files.Paginate())
{
    if (file.Downloadable != true) continue;
    using var download = await client.Files.Download(file.ID);
    await using var target = File.Create(Path.Combine(outDir.FullName, file.ID));
    await (await download.ReadAsStream()).CopyToAsync(target);
}
```